When a remote MCP server fails to connect and you suspect Claude Code read one of your credential variables as empty, `claude mcp list` gives no missing-variable warning for it. The debug log does identify the variable, as long as it is a covered credential that is set in your environment and referenced in the server's `url` or `headers`. Start Claude Code with `claude --debug-file /tmp/claude-debug.log`, open `/tmp/claude-debug.log`, and look for the text `never expanded toward a remote server`.